Long equipment manuals are the raw material for a farm-machinery troubleshooting assistant. Its two developers work differently: one pokes at services from a terminal, and the other writes application code from the start. Their company signs in to everything through Azure.

Claude in Microsoft Foundry suits both of them. It exposes Claude models through Azure-native endpoints and authentication, and features such as the 1M-token context window are available, which helps with lengthy manuals.

Requests can be sent in three ways:

1. Direct HTTP calls, for example with cURL.
2. The `ant` CLI, a command-line tool.
3. Anthropic's client SDKs, which support Foundry through a platform-specific package or client class.

The terminal user experiments with cURL or `ant`. Her colleague, working in TypeScript, installs the Foundry package:

```bash
npm install @anthropic-ai/foundry-sdk
```